**Q: What's the main knob for tuning Claude Opus 5? I've got some routine tasks and a few where quality matters above everything.**

Use effort, which is the primary control for steering Claude Opus 5 (`claude-opus-5`). The model supports the full ladder of five levels: `low`, `medium`, `high`, `xhigh`, and `max`.

The top level, `max`, is intended for capability-critical work, so it fits the few tasks where quality matters most. For the routine ones, the other four levels are there to choose from. One interaction to remember: Claude Opus 5 lets you disable thinking only at effort `high` or below.